Years of small patches have gone into the script that a community radio station uses to evaluate its Claude-based playlist-notes writer. It quietly repeats failed API requests until they succeed and never logs which model replied. The developer wants to keep using it.

That is possible in the `/claude-api hillclimb` workflow for tuning an app against a fixed eval, but a user-supplied runner needs checking before round 1. The first check is the served model: one smoke case is run, and `model` is read from the response, not the config. The second is retry behavior: request retries must back off with jitter (randomized variation in the waits) and must be counted rather than absorbed. The station's script hides its repeats, so it fails on counting and needs fixing. The `runner-scaffold.mjs` runner asserts both properties by default; a home-made script has to be verified by its developer.